**Three runs for the endpoints, two for the steps between**

Not every number from a configuration search carries equal weight. In two Anthropic searches dated September 6, 2026, a baseline or a confirmed result averaged three runs, a kept intermediate step rested on two, and other candidates were scored once or twice. Reported held-out scores came from 57 tasks kept out of the search's view, with the other 57 of the 114 available for searching. That design describes the tau2-bench retail experiments, driven by `hillclimb`, the configuration-search command of the Claude API skill, on Claude Opus 5 and Claude Sonnet 5.